**I've been hunting for the beta header that turns on system-role entries in the middle of a Claude conversation. Which one is it? I'm on the Python SDK.**

There isn't one to find. Mid-conversation system messages, meaning `{"role": "system", ...}` entries placed inside `messages`, require no beta header. In the Anthropic Python SDK you send them through the regular `client.messages.create` call. The condition that does apply is model support, so `MODEL_ID` below has to be a model that supports the feature; other models return a 400.

```python
response = client.messages.create(
    model=MODEL_ID,
    max_tokens=16000,
    messages=[
        {"role": "user", "content": "How do I read a JSON file?"},
        {"role": "system", "content": "Terse mode enabled - keep responses under 40 words."},
    ],
)
```